**I open my project every day, but older runs of its scheduled task keep disappearing. Is that a bug?**

It's how automatic deletion of idle sessions works in Claude Desktop on third-party (3P). From version 20.10192.0, using a project keeps its chats and tasks on the device, but runs of the project's scheduled tasks follow their own rule. The app deletes each run by that run's own idle time, and it does so even while the project is in use.

One exception applies. Where project chats are on, the runs stay with the project's other tasks, so they are not deleted one by one on their own idle time.